A game studio has split its Claude API usage into separate workspaces for art tools, dialogue writing and internal testing. Tomasz, the administrator, wants one receiver for event notifications and wonders which of the three workspaces should own it.

None of them has to. The Claude API offers organization webhook endpoints, which are HTTPS URLs that Anthropic delivers events to, and such an endpoint belongs to the organization as a whole rather than to one of its workspaces. Tomasz creates it with `POST /v1/organizations/webhooks`, sending the beta header `anthropic-beta: webhooks-2026-10-07` and a body with `url` and `enabled_events`.

The feature is in beta. Anthropic turns it on for each organization, and requests return `404` until then. Organizations with HIPAA readiness enabled cannot use it.